**How `ant apply` treats unmatched files**

`ant apply` (`ant` CLI 1.30.0 or later) infers which Claude API resource a file describes from its top-level `type` field, its directory, or its name. Files that match none of these rules, such as READMEs and CI configuration, are skipped unless you name them on the command line. Once named, the format decides the outcome: an unmatched Markdown file is treated as an agent, while an unmatched YAML or JSON file is an error.